**Q: One of my Claude Code workflows died halfway through. Do I have to rerun the whole thing from the top?**

No. Claude Code 2.1.345 added a way to resume a workflow that failed, and the same feature covers one that you stopped yourself. Open `/workflows` and press `p`. Agents that had already finished their part don't run again.

That release also added a way to select text in fullscreen mode without dragging the mouse: click where the selection should start, then Shift-click where it should end. This depends on your terminal, because it works only in terminals that pass Shift-clicks through to Claude Code.